Under `client.beta`, the Anthropic Ruby SDK has its own streaming call, `client.beta.messages.stream`, for Claude API requests that use beta features. It takes a `betas:` array alongside the other parameters. The stream that it returns has the same helpers as one from `client.messages.stream`, so `stream.text` and `stream.accumulated_message` are used in the same way and in the same order, text first. Here `betas` is the array of betas that the request uses.

```ruby
stream = client.beta.messages.stream(
  model: :"claude-opus-5-6",
  max_tokens: 64000,
  messages: [{ role: "user", content: "Write a haiku" }],
  betas: betas
)

stream.text.each { |text| print(text) }
```